When a podcast hosting company first enabled review of its agents, it unchecked the show-notes writer because that agent was still a prototype. The writer is now live for customers. A developer suggests switching the whole review off and setting it up again so that the agent list reappears.

Starting over is not needed. Risk detection in self-hosted Claude Managed Agents, the feature that checks the agents you choose and lists their risks, lets you change the selection after setup. On the **Risk detection** page in the console on your server, click **More actions**, the button shown as ⋯, and then click **Select agents**.

There the team can change the selection so that the show-notes writer is reviewed. The same menu item serves when an agent should be left out later. Checks call your inference provider and are billed to you.